Code that strips a conversation's history down to text blocks would drop something that the Claude Messages API expects back once a second model has taken over a refused request. The handover is recorded in a content block of type `fallback`, and that block stays where it was when the assistant turn is resent. The follow-up request also carries `fallbacks` and the beta header again. One case calls for removal: after the first model produced partial output in a stream, some blocks are omitted, as listed under "Send the turn back". These are the multi-turn rules of server-side fallback, which is in beta.